Two or three points about your codebase or about the code Claude just wrote, set off in the Claude Code conversation under the heading `★ Insight`, form what is called an `Insight` block. Claude writes these blocks in the Explanatory output style. After adding an API endpoint, for instance, one point might note that rate limits are set per route in `limits.ts`, which explains why the change added an entry there rather than a global default.